**Four explicit cache markers plus top-level `cache_control` gives me a 400 on the Claude API. Can't they be mixed?**

Mixing them is supported, but you've run out of slots. A Claude API request has 4 cache breakpoint slots, a breakpoint being a point in the prompt up to which the prefix is cached. Each explicit `cache_control` marker on a content block fills one slot, and the breakpoint placed by automatic caching (the top-level `cache_control` field) needs one as well. With all 4 already claimed by explicit markers there is no room left, and the request fails with a 400.

Either cut back to at most 3 explicit markers and keep the top-level field, or keep your 4 markers and remove the top-level field.